"A useful default" is how the `Workflow` tool description labels the hybrid approach in Anthropic's orchestration mode example for the Claude API (Python SDK, `claude-opus-5-6`). `Workflow` is a custom tool that runs independent subtasks as parallel agents. The sentence closes the description's "Quality patterns" paragraph:

```python
"A useful default "
"is hybrid: scout inline first to discover the work-list, then fan out over it.\n\n"
```

Scouting inline means the main agent looks at the task itself before delegating. The work-list it discovers is what the parallel agents are then assigned.